Which Apple devices can reach Claude through the Foundation Models framework? Those running an OS release whose framework supports server-side language models: watchOS 27, visionOS 27, macOS 27 or iOS 27, each currently a beta. The development machine also needs Xcode 27, likewise in beta. These are the requirements of Claude for Foundation Models, the Swift package involved, which carries beta status too, meaning that APIs might change before the beta ends.